If a metric is already gaining 5% per month, aiming for 6% does not qualify as ambitious, which is why the existing trajectory has to be checked when a target is chosen. Confidence matters too, and it is handled by writing down two numbers: a high-confidence one called the "commit" and an ambitious one called the "stretch". Both points are part of the advice on setting metric targets in the metrics-review skill of Anthropic's product-management plugin.